**What do the three capability entries on my channel server actually do?**

*I'm building a Claude Code channel and copied a `Server` constructor that declares three capabilities. Which one is responsible for what?*

A channel is an MCP server that pushes events into a Claude Code session, and each entry switches on a separate behavior:

- `claude/channel` makes Claude Code register the notification listener, so your events reach the session.
- `claude/channel/permission` opts the server in to permission relay, which forwards tool approval prompts to the remote side so you can approve or deny from there. Relay is meant for channels with a trusted sender path.
- `tools` lets Claude discover your reply tool, the tool it calls to send messages back.

Channels are in research preview, and Team and Enterprise organizations must explicitly enable them.